Donated books arrive at a small library with handwritten notes, and its Ruby cataloguing app digs titles out of Claude's replies with regular expressions. The maintainer wonders whether fixing this means leaving Ruby.

It doesn't. Structured outputs on Claude Platform make the response follow a JSON schema sent with the request, and Ruby has its own SDK helper options for the feature, as Java and PHP each do. A schema that exists as plain JSON rather than as a Ruby type goes straight into `output_config.format`, with `additionalProperties` set to `false` on every object:

```ruby
client = Anthropic::Client.new

response = client.messages.create(
  model: Anthropic::Model::CLAUDE_OPUS_5_6,
  max_tokens: 1024,
  messages: [
    { role: "user", content: "Extract the title and author: Middlemarch by George Eliot, torn cover." }
  ],
  output_config: {
    format: {
      type: "json_schema",
      schema: {
        type: "object",
        properties: { title: { type: "string" }, author: { type: "string" } },
        required: ["title", "author"],
        additionalProperties: false
      }
    }
  }
)

text = response.content.find { it.type == :text }.text
book = JSON.parse(text)
```

This request uses `claude-opus-5-6`. Unsupported schema features return a 400 error.